**Who does what: the legal-clinic `status` skill compared with the people in the clinic**

The `status` skill in the legal-clinic plugin, part of Anthropic's claude-for-legal repository on GitHub, drafts case status summaries for clients, supervising professors and courts. It lists three things that it does not do, and it leaves a fourth choice to the lawyer. The table sets the skill's share beside the human share.

| Task | The skill's part | The people's part |
|---|---|---|
| Deciding what the client is told | Drafts a status update | Student and professor talk, then the student talks with the client |
| Court filing | Drafts the document | Professor reviews, and filing follows clinic procedure |
| "Student's assessment" in an internal status | Can scaffold the section | Student writes it |
| Next step | Presents a decision tree | Lawyer picks |

The first limit matters especially for bad news and case weaknesses. The skill's reasoning is that "Status updates are status, not strategic advice." The order is fixed: the student and professor have the conversation before the student brings it to the client.

On filing, the skill says that it does not file anything with a court.

The third limit concerns the internal summary that goes to the professor. Its assessment section holds the student's own thinking, so the skill says that a draft can supply a scaffold but cannot write the content.

Finally, the skill instructs Claude to close with a next-steps decision tree, a set of options defined under `## Outputs` in the plugin's CLAUDE.md config file and customized to what was just produced. In the skill's words, "The tree is the output; the lawyer picks."